**Which hook to use for structured output after Claude Code 2.1.354**

To block or read structured output from a hook in Claude Code, use a `PreToolUse` hook on `StructuredOutput`. This became the advice on December 21, 2026, when release 2.1.354 took back a feature that 2.1.353 had introduced. The reverted feature let a different hook type block structured output or read it in `last_assistant_message`, and that hook type was `SubagentStop`.